N26, the fully licensed digital bank, ran into an operational problem as it rapidly grew its customer base across multiple European markets. According to Anthropic's customer story about N26, many essential processes stayed manual, document-heavy and time-consuming. Teams spent more and more time classifying documents, extracting information, translating, and drafting materials based on complex multilingual sources, while rising interaction volumes created bottlenecks for customers and staff.